Whenever a Model Context Protocol (MCP) community thread turns hostile, Dana steps in to calm it down. She has no tools to act and no formal standing when someone behaves badly, and she has little interest in merging code.

The Community Moderator role suits her. In the contributor ladder of SEP-2148, created on 2026-01-15, a Community Moderator handles code of conduct (CoC) enforcement and community health. The privileges are moderation rights on community platforms and incident handling.

This role is a parallel track, so it does not depend on becoming a Maintainer. It requires two things: Member status and an appointment. Dana would first need to become a Member, an established and active contributor, which takes a minimum of 2-3 months of meaningful contributions. Member status alone does not confer moderation rights. SEP-2148 is Final and records the accepted design without later changes.